**A conversation about where to host an Inference hooks server**

Inference hooks let a Claude Enterprise organization route content such as prompts to its AI security server for an allow or deny verdict before Claude processes it. In this exchange, a network engineer and an Owner settle the hosting.

**Engineer:** What does the address have to look like?

**Owner:** An `https://` URL on port 443, on a publicly routable host, reachable without redirects. I'll enter it myself, because setup needs the `organization:manage` permission in claude.ai. Owners and Primary owners have it, and your Admin role doesn't.

**Engineer:** Staging listens on port 8443.

**Owner:** That isn't port 443. When a URL fails the structural check, **Test connection** reports "URL rejected", and the remedy is `https://` on 443.

**Engineer:** Could I expose my workstation through ngrok just for the trial?

**Owner:** No. Anthropic's network policy blocks ngrok and similar reverse-tunnel services, so they're unsupported for testing too. Put the server on a domain we control.

**Engineer:** What if I give you an IP address?

**Owner:** A private or internal one produces "Private or internal IP". So does `localhost`, and so does an IPv6 address used as the host.

**Engineer:** Then a hostname that points at the internal address?

**Owner:** That fails as well, under a different label. A hostname resolving to a private address shows "Transport error", the same result you get when DNS resolution, the TLS handshake, or the connection itself fails.

**Engineer:** Our load balancer redirects some paths.

**Owner:** Give me the final URL. Redirects aren't followed; they count as failures, and any status other than 200 is reported as "Non-200 status".